Two weeks after switching on automated monitoring with Claude, an SRE manager is asked whether it is helping. Too few fixes have shipped to count outcomes, so he needs an early signal.

The AI-native SDLC playbook gives a leading indicator for its Stage 6 (Maintain) monitoring loop: the time from a control-band breach to an `intent.md` in the triage queue. A control band is a range around a metric's normal level, and `intent.md` is the document in which the agent writes its diagnosis. He compares that time with the old one, from incident to post-mortem action.

The starting point is already recorded. The deterministic detection script that watches the metric and invokes Claude keeps a log holding the breach timestamp and the tier of the incident. He takes the breach time from that log and measures to the moment the finding appears in the queue.